**Q: So to show who's in my Zoom Video SDK session in Vue, I have to poll on a timer, don't I?**

No timer is needed. The Vue 3 example in the Zoom plugin for Claude (anthropics/knowledge-work-plugins) keeps a reactive participants list current through three client events: `user-added`, `user-removed` and `user-updated`. Each triggers one function that refreshes the list from `getAllUser()`. Here `zmClient` is the Video SDK client, also stored in the `client` ref.

```typescript
zmClient.on('user-added', updateParticipants);
zmClient.on('user-removed', updateParticipants);
zmClient.on('user-updated', updateParticipants);

const updateParticipants = () => {
  if (client.value) {
    participants.value = client.value.getAllUser();
  }
};
```

The template keys each row by `userId`, prints `displayName`, and reads `bVideoOn` to show Video On or Video Off:

```vue
<div v-for="p in participants" :key="p.userId">
  {{ p.displayName }} - {{ p.bVideoOn ? 'Video On' : 'Video Off' }}
</div>
```